**How `modernize-verify` counts a fresh input**

`modernize-verify`, the Code Modernization plugin's independent re-check, invents fresh inputs that development did not use. One of them counts only through a non-empty output that differs from every development output. Status lines such as COMPLETED repeat by nature, so they do not count. Once the outputs are listed in `fresh-cases.json`, Claude compares the legacy and new sides with this command, where `$system` is the system's name:

```
python3 "${CLAUDE_PLUGIN_ROOT}/scripts/compare.py" analysis/$system/equivalence/fresh-cases.json --out analysis/$system/equivalence/FRESH_EQUIVALENCE.json
```